`Cannot switch renderers in this session` is the message Claude Code prints, along with the reasons, when it declines to relaunch into another renderer, such as after `/tui fullscreen`. It appears when the session has a restriction that Claude Code can't pass to the restarted process. Examples include a `--system-prompt` replacement, a `--tools` allowlist, `--setting-sources`, and deny or ask rules that a hook or an SDK permission update added for this session only. In that case nothing is switched and nothing is saved.